When a corpus cannot fit in a context window, the reading has to be split and the results merged afterward. One approach passes accumulated findings from session to session, with the same model taking each part in its own session. Another has an orchestrating agent hand every part to a subagent, one call per part. Anthropic measured both on Claude Managed Agents in its internal defect-search benchmark: 130 defects planted across 201 parts, roughly 22 million tokens of Python source. All configurations closed with one additional session, using no subagents, whose job was to put the findings together.